A tabletop role-playing app lets a game-master assistant keep campaign notes between sessions. An early revision of one note gives away the villain's identity, and the developer wants to deal with that single revision. He searches the Python SDK for a way to delete or archive it and finds neither.

In Claude Managed Agents, such revisions are Memory Versions, and their methods are `list`, `retrieve` and `redact`. They can be neither deleted nor archived, and `redact` takes the place of a removal method:

```python
client.beta.memory_stores.memory_versions.redact   # one version
client.beta.memory_stores.memories.delete          # the memory itself
```

Memories, the notes themselves, follow a different rule: they have `delete` but no `archive`. These memory store endpoints are in beta under the header `agent-memory-2026-07-22`, which the SDK sets. Sending `managed-agents-2026-04-01` alongside it on a memory store request returns a 400.